**We just signed up for Claude Enterprise, and lots of staff already have their own Claude accounts on work emails. Can we pull those in?**

Yes, with a feature called domain claiming. It lets Claude Enterprise admins discover, claim, and migrate existing personal Claude accounts (Free, Pro, and Max) that use a verified company domain into the Enterprise workspace. Your organization can consolidate accounts on day one of the deployment, and people who have been using Claude on personal accounts can keep their work.

Domain claiming is supported on Claude Enterprise plans only. How you bought the plan makes no difference to how it works: it is available and behaves the same whether you purchased directly through Anthropic or through the AWS Marketplace.